An agent environment is one of three things that a Claude Managed Agents (beta, header `managed-agents-2026-04-01`) program for async tools needs before any code is written. The second is the latest version of the SDK. The third is a credential that the SDK can locate, and a CLI sign-in counts as one. With such a credential available, the Python client is constructed with no arguments:

```python
from anthropic import Anthropic

client = Anthropic()
```